**Which env var carries the per-session secret?**

*Self-hosted Claude Managed Agents. Sandbox launched per work item, memory store attached, work items failing over a missing token.*

`ANTHROPIC_WORK_SECRET`. The script that launches the sandbox has to forward that variable into it. The SDK's `EnvironmentWorker`, when it services an already-claimed work item with Python's `.handle_item()`, falls back to this variable for the per-session `secret`. Without the secret, a session with memory stores fails with the log line `the work item carried no sessions token`.

One case can't be solved by forwarding. If you use an in-process worker, meaning that polling and running happen in a single process, and it still prints that line, contact support. The other known cause is that memory on self-hosted isn't enabled for your organization.